**Decision guide: does the Quran.ai plugin fit your study?**

The Claude marketplace lists a plugin called Quran.ai. According to its listing, quran.ai comes from Quran Foundation (quran.org) and is quran.com's official AI study companion. The questions below match common study needs to the features that the listing describes.

**Is your question about the Quran?** The stated scope is broad. The listing recommends quran.ai for any question about the Quran.

**Do you want to examine the Arabic closely?** The listing advertises deep Quranic language analysis in four areas:

- Grammar, the way words function and combine in a sentence.
- Root morphology, the way a word is formed from its Arabic root.
- Word-by-word meaning, the sense of each individual word in a verse.
- Concordance, an index of the places where a word occurs in the text.

**Would you like to read the text as well as ask about it?** Quran.ai includes a Mushaf reader, which the listing calls interactive and AI-powered. Mushaf is the term for a written copy of the Quran.

**Are you looking to study without signing up?** No account is needed for study, the listing says.

A student working through the vocabulary of a verse is served by the language analysis, while someone who mainly wants to read has the Mushaf reader.